No manual append is needed when stepping through a Claude API tool conversation one turn at a time in Ruby. The beta tool runner in the Ruby SDK has already added the assistant message and the tool result to the history when control returns to your code. From there, a follow-up can be inserted with `feed_messages`, and a request setting can be edited in place with `runner.params.update(...)`. The method that provides this step-by-step control is `next_message`.

```ruby
runner = client.beta.messages.tool_runner(
  model: Anthropic::Model::CLAUDE_OPUS_5_6,
  max_tokens: 1024,
  max_iterations: 10,
  tools: [GetWeather.new],
  messages: [{role: "user", content: "What's the weather in Tokyo?"}]
)

message = runner.next_message
runner.params.update(max_tokens: 2048)
runner.feed_messages({role: "user", content: "Now do Osaka."})
```